Three choices shape how much a Workspace listing returns in the Anthropic Terraform provider: whether archived Workspaces count, whether the organization's default Workspace counts, and how many items to fetch. The `anthropic_beta_workspaces` data source gives each choice its own optional argument. Archived Workspaces are governed by the Boolean `include_archived`, and the default Workspace by the Boolean `include_default`. The ceiling is the number `max_items`. A value of 0 does not mean zero results: like leaving the argument out, it fetches every item.

```hcl
max_items = 10
```